**Quality engineer here. If stock is sitting under inspection in M3, am I right that Claude for Manufacturing won't count it as available?**

You are right. The Claude for Manufacturing plugin's ERP connector file says that in Infor M3 the inspection status is on the balance, in the field `BalanceIdStatus`, which the plugin reads through the `MMS060MI_List` call for on-hand stock by location and lot. A value of `1` means under inspection, `2` means approved and `3` means rejected. Stock under inspection is not available stock. When the plugin works on containment for an NCR, a nonconformance report, it reads stock under inspection as already held.